**Moving text from one language to another**

A person who needs text translated can use a tool that knows over a dozen languages, provided they expect success to vary from case to case. Anthropic's Claude fits that description. Because of the data it was trained on, its strongest language is English, although it can translate among the languages that it knows.